**Tabletop drill transcript: a lost laptop with cluster access**

*Setting: a Claude Enterprise organization with two research preview MCP tunnels, both on release 3.0.0 or later. Each tunnel's page shows a **Beta token**.*

**Facilitator:** A laptop is missing. It held a Tunnels API key and credentials for the cluster that runs one of the tunnels. What happens first?

**Owner:** I open the **Tunnels** page, choose **Manage keys** under **Tunnels API**, and revoke the keys.

**Engineer:** Only the key from the laptop?

**Owner:** Each active key. For tunnels that show a Beta token or say "Use connect tokens for this tunnel," that step applies whenever a Tunnels API key, a cluster, a host or an Owner's account could be exposed.

**Facilitator:** The keys are revoked. Two cases apply here. Which comes next?

**Engineer:** The cluster. A possibly exposed cluster, host or Owner's account sends us to the procedure for responding to a compromised MCP tunnel, and that procedure includes the check of each tunnel.

**Facilitator:** Does that finish the drill?

**Owner:** No, because the key case still applies, and it comes last. The sequence is to revoke every active key, respond to a compromised tunnel, and then handle the exposed key.

**Engineer:** The laptop could reach only one cluster. Is the second tunnel out of scope?

**Owner:** It is in scope. A possibly leaked Tunnels API key means that we treat each tunnel's Beta token as exposed. A Beta token can't be revoked, so I rotate both, which disconnects the tunnel clients that use them, and I contact our Anthropic account team. The key case ends with a check of each tunnel.